**When a Claude plan chat would continue on a Console API key**

Carrying a chat from a Claude plan over to a Console API key stopped being silent in Claude Code 2.1.348 (December 15, 2026): both VS Code and `claude -p` paused before doing it. The remedy depended on the surface. A `claude -p` run needed one of two added flags, `--allow-account-switch` or `--fork-session`, while a VS Code user proceeded with the `/fork` command.